`session.thread_created` and `session.thread_idled` are Claude Managed Agents webhooks (beta) for multiagent threads. The first fires when a new thread opens: an additional agent called by the session's agent is starting work, or the session's advisor is being consulted. The second fires when an agent in a multiagent interaction is waiting for input. Both events, along with `session.thread_terminated`, also fire for each thread of a workflow run.